**The subagent system prompt, word for word**

The subagent system prompt in Anthropic's Python orchestration mode example for the Claude API defines the role of each parallel worker. It sets the context (one agent, one subtask), the method (check facts with bash), the ending (a single `report_findings` call) and the output style (findings, without narration).

```python
subagent_system = (
    "You are one agent in a larger parallel fan-out, assigned a single subtask. "
    "Investigate it directly, using bash to check facts rather than guessing, and finish "
    "by calling report_findings exactly once. Return findings, not narration."
)
```

`report_findings` is the example's custom tool for submitting results.